A climbing gym's membership assistant calls two home-grown functions. One throws an exception when the door-lock vendor is offline, and the other returns an empty string after freezing an account. The developer needs the agent to hear about both outcomes.

Claude Managed Agents accepts failures as ordinary results: the Python client sends `user.custom_tool_result` with `is_error` set to True and the message as a text block in `content`. Anthropic's reference loop (Python 3.11+, `anthropic` 2.19.0+) does so for any exception, which keeps one broken tool from halting everything else.

```python
is_error = False
try:
    text = await call_tool(call.name, call.input)
except Exception as error:
    text, is_error = f"Tool failed: {error}", True
await send({
    "type": "user.custom_tool_result",
    "custom_tool_use_id": call.id,
    "content": [{"type": "text", "text": text or "(no output)"}],
    "is_error": is_error,
})
```

`call_tool` is the app's async dispatcher, and `send` wraps `sessions.events.send` with retries. The empty reply goes out as the placeholder `(no output)`.